**Two exceptions for `tags.claude_apps[<key>]` grouping**

`tags.claude_apps[<key>]` is the group-by value that includes chat and session tags in Claude Platform's Usage and Cost Analytics API (beta, header `analytics-usage-cost-2026-08-24`). It has the same grouping limits as a project tag, apart from two cases. Alongside `claude_project_id`, `time_bucket_width` must be `1d` or not set. Alongside any other tag, project tags included, the limits for grouping with another dimension apply, which makes 3 days the longest range. A request that breaks a limit returns a `400` error.